`data: [DONE]`, `exception`, and `truncated` all went away in Claude API version `2023-06-01`. The first was an event in streamed server-sent events (SSE), and Anthropic dropped it as unnecessary when the new streaming format was introduced. The other two were legacy values in responses. A client that upgrades to `2023-06-01` from `2023-01-01` no longer receives any of the three.